`entryId` and `apiKey` are the two credentials that the Zoom plugin's Contact Center Android runbook tells developers to confirm in a Zoom Contact Center integration. According to the runbook, `entryId` is needed for chat, video and ZVA entry points, while `apiKey` is needed for scheduled callback and campaign/tag use cases. If in-client app behavior is needed, the runbook also says to verify the Zoom App credentials and the required scopes.